**Letting Claude forward messages for a field office**

A regional manager spends each morning forwarding inspection reports to the right engineers and wants Claude Desktop to do it for him. His tenant administrator is working out what to enable.

The permission that fits is `Mail.Send` in the Microsoft 365 connector for Claude for Government. With it, Claude can send mail, send drafts and forward mail on the signed-in member's behalf. The administrator selects it under **Access** on the **Microsoft 365** card of the Config page, then adds and approves it on the Entra app registration.

Forwarding depends on a second permission. Both forwarding and sending drafts use a mail read permission for pre-send checks, and any one of `Mail.Read`, `Mail.Read.Shared` or `Mail.ReadWrite` serves. `Mail.Read` and `Mail.Read.Shared` are selected by default when the card is first opened, so the administrator should confirm that at least one of the three is still in place.